**Q: With "Skip all approvals" on in a Claude Desktop task, are Claude's browser actions still checked?**

Mostly not. Skip all approvals is the name that tasks use for the Bypass permissions mode. For third-party (3P) deployments, Claude Desktop v20.24353.0 (2027-01-05) changed this mode so that Claude's steps in the built-in browser and in Chrome run without Auto mode's check, and mostly without asking the user.

Your rules aren't dropped, though: deny rules and ask rules still apply in this mode. An administrator who doesn't want the mode available can turn it off by setting `disableBypassPermissionsMode` to `true`.